**`file_not_found` and the other text editor error codes**

In the Claude Messages API, the value `file_not_found` belongs to the error codes of the `text_editor_code_execution` server tool. It shares that list with `execution_time_exceeded`, `too_many_requests`, `unavailable`, and `invalid_tool_input`. The value arrives in `error_code`, accompanied by an `error_message` that may hold text or may be null, so display code should allow for an absent message. Both fields belong to the object typed `text_editor_code_execution_tool_result_error`.